**Q: I've defined `batch_tool` so Claude can bundle calls. What should the Python function behind it look like?**

The Claude Academy course "Claude with Amazon Bedrock" uses a short handler called `run_batch`:

```python
def run_batch(tool_input):
    batch_output = []
    for invocation in tool_input["invocations"]:
        tool_name = invocation["name"]
        args = json.loads(invocation["arguments"])

        tool_output = run_tool(tool_name, args)
        batch_output.append({"tool_name": tool_name, "output": tool_output})

    return batch_output
```

It loops through each invocation that Claude listed, extracts the tool name, and parses the arguments with `json.loads`, because they arrive as a JSON string. Each call goes through `run_tool`, the existing function that runs a tool by name, so the individual tools are reused. The return value is a list with one `tool_name` and `output` pair per invocation. Remember to add a `batch_tool` case to `run_tool` that calls `run_batch`.